To fetch the transcript of a single local session from Anthropic's Compliance API, put the session ID in `LOCAL_SESSION_ID` and your key in `ANTHROPIC_COMPLIANCE_API_KEY`, then run:

```bash
curl https://api.anthropic.com/v1/compliance/apps/sessions/local/$LOCAL_SESSION_ID/messages \
    -H 'anthropic-version: 2026-10-21' \
    -H "Authorization: Bearer $ANTHROPIC_COMPLIANCE_API_KEY"
```

With no query parameters, up to 100 results come back, starting from the oldest call. The operation being called is Retrieve local session messages, GET `/v1/compliance/apps/sessions/local/{local_session_id}/messages`.